# How to complete the Clinic Wait Time Project, Part 3

This exercise belongs to the lesson "Discernment for user experience" in Claude Academy's "AI Fluency for Builders" course. It takes the clinic app you have been building, the Clinic Wait Time Checker, and examines it through a user experience lens.

**Step 1: Write a design spec.** Cover three subjects: user flows, information hierarchy and interaction patterns. State your accessibility requirements as well, because AI does not get accessibility right by default.

**Step 2: Rebuild the app with AI.** Have AI build against the spec you wrote.

**Step 3: Critique the result.** Identify where AI nailed it, and identify where the output is technically correct but experientially flat. The lesson supplies four criteria for judging the interface:

- Clarity & Mental Model
- Information Hierarchy
- Accessibility
- Feedback & Error Handling

**Step 4: Run a quick accessibility audit.** Specifying accessibility is only the first half of the work; the second half is auditing what comes back. Document whatever AI missed.

**Step 5: Reflect.** The lesson closes with two questions. First, reread your spec and ask how much of it describes what the interface does, compared with how it should feel to use. Second, with the accessibility check behind you, ask whether you built with accessibility in mind from the start or added it at the end.